**Our sync script updates the project's files every night. That keeps the project "active" for retention, right?**

No. In Claude Desktop on third-party (3P), a change that another program makes to a project's files doesn't count as use of the project, and Code sessions don't count either.

This matters because version 20.10192.0 or later keeps a project's chats and tasks from automatic deletion until nobody has used the project for the retention period. Actions that do count include, for example:

* a message in one of the project's chats or tasks
* opening one of them, or the project's page
* a change to the project's name, instructions, or folders
* a file that the user adds or removes in the app
* a run of one of the project's scheduled tasks